"Open" is the access status of Claude models that are available to all Amazon Bedrock customers. Six models have it on the `bedrock-mantle` endpoint, where Claude in Amazon Bedrock serves the Messages API. Amazon Bedrock sets access criteria one model at a time, so the status applies only to these versions.

| Model | Model ID |
| --- | --- |
| Claude Fable 5.1 | `anthropic.claude-fable-5-1` |
| Claude Fable 5 | `anthropic.claude-fable-5` |
| Claude Opus 4.8 | `anthropic.claude-opus-4-8` |
| Claude Opus 4.7 | `anthropic.claude-opus-4-7` |
| Claude Sonnet 5 | `anthropic.claude-sonnet-5` |
| Claude Haiku 4.5 | `anthropic.claude-haiku-4-5` |